**`structuredPatch` in the `Edit` tool's output (Python Agent SDK)**

`structuredPatch` is a key in the output of `Edit`, the Claude Agent SDK tool that replaces text in a file. In the Python SDK it is a list of diff hunks describing the change. Each hunk has four integers, `oldStart`, `oldLines`, `newStart` and `newLines`, plus `lines`, a list of strings.

```python
"structuredPatch": [
    {
        "oldStart": int,
        "oldLines": int,
        "newStart": int,
        "newLines": int,
        "lines": list[str],
    }
],
```